After a platform engineer pushed one settings file to every machine in the fleet, the nightly build jobs that call Claude Code with an API key began quitting the moment they started. The file came from the rollout of a Claude apps gateway, the self-hosted service that signs developers in with corporate SSO.

The cause is two keys, `forceLoginMethod` and `forceLoginGatewayUrl`. On a machine whose managed settings set them, a session that authenticates with `ANTHROPIC_API_KEY`, `ANTHROPIC_AUTH_TOKEN` or `apiKeyHelper` exits at startup. The engineer should deploy those keys to developer machines only and leave them off CI runners.

The CI jobs themselves should be configured against the model provider directly. Gateway sign-in runs a browser device flow that a developer must approve, and no developer is present to do that in an unattended pipeline.